Mode 1 of the gap-surfacer skill, part of the regulatory-legal (Regulatory Counsel) plugin in Anthropic's claude-for-legal repository, is the ingest mode. When the plugin's policy-diff skill finds gaps between a regulation and company policy, this mode tells Claude to append them to `gap-tracker.yaml`, the file that tracks policy gaps. Claude is also told to de-duplicate on the way in, under the rule "same requirement + same policy = same gap", so a gap that is already recorded is not counted a second time.